**Fourteen characters where a page of instructions should be**

Retrieving a newly created patent-watch agent, a developer finds that its system prompt reads `@./prompt.txt` and nothing more. The agent was created with the Anthropic CLI (`ant`) using `--system "@./prompt.txt"`.

`@path`, the CLI's shorthand for inlining a file, is not reliable on plain scalar flags. Some send it as written, including `--system` on `ant beta:agents` and `--content` on `ant beta:memory-stores:memories`. To load a file into one of those fields, set the field in a stdin body. The body is merged with flags, so the name and model can stay on the command line:

```sh
ant beta:agents create --name "Researcher" --model '{id: claude-sonnet-5-6}' <<'YAML'
system: "@./prompts/researcher.txt"
YAML
```

Quoting the delimiter as `<<'YAML'` turns off shell expansion inside the body.